**Which machine's settings govern hooks over SSH**

When Claude Desktop opens an SSH session, the Claude Code in that session takes its managed settings from the remote machine where it runs. That determines where an administrator enforces hooks. Users' computers are the place for keys that limit where sessions run, such as `sshHostAllowlist`, but they are the wrong place for hook rules. Deploy hook policy in the managed settings of the remote machine instead.